**When streaming fails, Claude Code retries without streaming, and I've seen those replies cut short. Were the limits ever raised, and can I turn the retry off entirely?**

Yes to both, in Claude Code 2.1.83 (March 25, 2026). That retry is called the non-streaming fallback. The release raised its token cap from 21k to 64k and its timeout from 120s to 300s (local), so that fallback requests were less likely to be truncated.

For people who don't want the fallback at all, the same version added the environment variable `CLAUDE_CODE_DISABLE_NONSTREAMING_FALLBACK`, which disables the non-streaming fallback when streaming fails.